Mateo runs a Go translation service that calls Claude through Vertex. His configuration names one specific region, and his manager asks whether the service could target something broader: either worldwide or across the United States as a whole.

The Vertex support in the Anthropic Go SDK (anthropic-sdk-go) gained both options, in different releases. Version 1.5.0, released on 2025-07-03, added support for the global region endpoint. Version 1.30.0, released on 2026-04-03, added support for the US multi-region endpoint.

Mateo's service is on version 1.12.0. That is new enough for the global endpoint but too old for the US multi-region one, so choosing the US option means upgrading to 1.30.0 or later first. If the team later considers Europe, the Vertex EU region came in version 1.35.0 (2026-04-10).